**Planning a schedule for engineers, not for the model**

A manager who asks Claude Opus 5.6 how long a list of features will take usually gets an answer based on the model building them itself. If engineers are the ones building, the prompt should say that people will do the work. Whether the question concerns one task or an entire roadmap, treat the figure as rough. Nothing has to be added to existing prompts for the model to give these time estimates.